A held-out set, in the playbook of Anthropic's forward deployed engineering (FDE) team, is a group of eval cases that the team does not use for hillclimbing, the iterative refinement of an agent's instructions against a benchmark. The playbook recommends checking the agent against these cases before each release. Its reason is that repeated changes to prompts and skills can tune an agent to the eval set rather than to the task itself.